A consultant points Claude Code at a different configuration folder by setting the `CLAUDE_CONFIG_DIR` environment variable. After an update, her personal preferences about code style seem forgotten, although the file in her home directory is untouched.

This matches a known condition: with `CLAUDE_CONFIG_DIR` set, instruction files in `~/.claude` can stop loading in Claude Code v2.1.347 or later. Her preferences live in `~/.claude/CLAUDE.md`, the markdown file of persistent instructions. To keep it loading, she imports it from the new folder by adding this line to `$CLAUDE_CONFIG_DIR/CLAUDE.md`:

```markdown
@~/.claude/CLAUDE.md
```

She can run `claude --version` to see which version she has, and `/context all` to review the files listed under **Memory files**.